**Q: Simulator OK for testing App Attest against the Claude API, or do I need real hardware?**

Real hardware. App Attest, which authenticates iOS and macOS apps calling the Claude API directly from the device, requires a physical device. The Simulator cannot perform it. Being physical isn't sufficient either, because hardware without a Secure Enclave also cannot perform App Attest.

You can keep developing in the Simulator by authenticating to the Claude API with an API key instead, then move to a physical device with a Secure Enclave when you want to exercise App Attest itself. Apps use App Attest through the Claude for Foundation Models Swift package, which is in beta and requires the OS 27 betas.